# Decision guide: connecting Claude Code to something outside the terminal

Claude Code reaches external systems through channels, cloud sessions, Claude Tag, standard MCP servers and Remote Control. Start from what you need to happen.

**The task is self-contained and you will review it later.** Use a cloud session. The work runs in a fresh cloud sandbox cloned from GitHub, which suits delegated async jobs.

**The task begins in a team conversation.** Use Claude Tag, where an `@Claude` mention in a channel or thread spawns a cloud session.

**Claude should read or query a system when a task calls for it.** Connect a standard MCP server. Claude queries the server during a task or subscribes to its events, which gives it on-demand access to that system.

**A local session is in progress and you have left your desk.** Use Remote Control to steer that session from claude.ai or the Claude mobile app.

**Something should be checked at regular intervals.** Use session-scoped scheduled tasks, which poll on a timer.

**An outside service should notify the session when something happens.** Use a channel, an MCP server that pushes events into your running local session so Claude reacts without polling. Events arrive only while the session is open.

Check availability before picking the last option. Channels are a research preview that requires claude.ai or Console API key authentication with feature-flag fetching left on, and they are unavailable on Amazon Bedrock, Google Cloud's Agent Platform and Microsoft Foundry. On Pro, Max and Ultra plans, users opt in per session with `--channels`. On claude.ai Team and Enterprise plans, channels stay blocked until the organization enables them.